Reporting the sum of 2 and 3 back to Claude from a manual Go tool loop requires three pieces of information. Claude's call is identified by `block.ID`, which is the `tool_use_id`. The content is a string, for instance `fmt.Sprintf("%d", in.A+in.B)`, which gives `"5"` here. The `isError` flag is `false` because the addition worked. One Go SDK helper takes these in that order and returns a ready `ContentBlockParamUnion`:

```go
anthropic.NewToolResultBlock(block.ID, result, false)
```